`modelOverrides` in Claude Code covers more than the `/model` picker. It also applies when you pass an Anthropic model ID directly through the `--model` flag, the `ANTHROPIC_MODEL` environment variable, or an `ANTHROPIC_DEFAULT_*_MODEL` variable. Before v2.1.200, `--model` and the environment-variable values went to the provider as-is and skipped the override map. When managed settings define `availableModels`, only managed overrides apply to these directly passed IDs. With an entry for `claude-opus-4-7` in place, this variable resolves to the mapped provider string:

```bash
export ANTHROPIC_MODEL='claude-opus-4-7'
```